**Decision guide: which Cardputer script fits the task**

The cardputer-buddy skill, part of the cwc-makers plugin in Anthropic's claude-plugins-official repository, covers four jobs on a Cardputer-Adv that the m5-onboard skill has already provisioned: adding an app, pushing a single changed `.py` file without re-flashing, watching serial logs, and running a one-shot REPL command. Each job has a script in the local `build-with-claude` clone. In every command, `<PORT>` stands for the port that `detect.py` reported on its last run, such as `COM3`, `/dev/ttyACM0` or `/dev/cu.usbmodem1101`.

**If a new app has been written,** push it with the installer, which does not re-flash the device. The skill's matching trigger phrase is "add an app".

```bash
python3 onboard/scripts/install_apps.py --port <PORT> --src buddy
```

**If only some files have changed,** use `push.py`, which sends a subset of files over USB-serial. The trigger "push to the cardputer" brings up the skill.

```bash
python3 buddy/scripts/push.py --port <PORT> --files apps/snake.py
```

**If the question is what the device is logging,** `tail_serial.py` watches the device's logs. This corresponds to "tail the device".

```bash
python3 buddy/scripts/tail_serial.py --port <PORT>
```

**If one command should be executed on the device,** `repl_run.py` performs a one-shot exec in the REPL, the interactive MicroPython prompt, taking the code through `--script`. The related phrase is "run on the device".

```bash
python3 buddy/scripts/repl_run.py --port <PORT> --script "import os; print(os.listdir('/flash'))"
```

The last three scripts make up the dev loop tooling in `buddy/scripts/`, while the installer is in `onboard/scripts/`. Follow-up work after the plugin's `/maker-setup` command is also listed as a trigger for the skill.